Dog-show stewards consult an app that sends Claude a breed standard, a ring procedure guide and a list of that day's schedule entries. Under each answer, the developer wants a label saying which of the three the evidence came from, and first considers matching the quoted words against every file.

Citations in the Claude API make that search unnecessary. Each citation carries a document index, which counts from 0 over the list of all documents in the original request, across all messages. In the order above, 0 is the breed standard, 1 is the procedure guide and 2 is the schedule. Keeping the documents in an ordered list turns the label into a lookup.

If the schedule is a custom content document, made of blocks the developer supplies, its citations also give a 0-indexed block range that maps to that original content list.